**Recording a user's choice to let Claude look after their pull requests**

PR Steward is the setting that lets Claude look after a user's pull requests, and a user with nothing saved for it falls under the organization's setting. Anthropic's Compliance API reflects that starting state with a `previous_value` that is null or absent, which shouldn't be read as false. The new state is in `current_value`, an optional boolean or null. In `GET /v1/compliance/activities`, the change is listed in the `updates` of a `claude_user_settings_updated` activity as the `ClaudeCodePrStewardEnabled` object, type `claude_code_pr_steward_enabled`.